**I have a work Outlook account, a personal Gmail and an old mailbox on my own domain. Would the Mailopoly plugin need a separate connection for each one?**

No. Mailopoly is a plugin listed in the Claude marketplace on claude.com, and its listing says that it connects all of your accounts at once. The providers it names are Gmail, Outlook, Yahoo and iCloud, along with any IMAP mailbox. According to the listing, your AI assistant then gets every one of those accounts through a single connection. Your Outlook and Gmail accounts are both named outright, and the mailbox on your own domain is covered by that description if it is an IMAP mailbox.